**Listing past events to restore run state**

The list of a session's past events is the recovery source for workflow runs (executions of agent-written workflows) after a reconnect in Claude Managed Agents (beta). A new stream connection delivers only events emitted after it opened, and no endpoint lists runs. Filter the listing with `types`, giving one entry for each event type you want. Then page through it by passing each response's `next_page` as `page` (`--page` in the CLI, `Page` in C# and Go). Stop when `next_page` is `null` or missing.